Most RFQs come in with at least one gap, so a recommendation that waited for customer answers would stall on nearly all of them. The alternative is to score straight away, label the result provisional for as long as questions are open, and say exactly which unanswered questions would change it. An estimator can then pursue the answer that matters instead of chasing all of them equally. This is how the customer-inquiry-intake skill in the Claude for Manufacturing plugin handles its bid/no-bid recommendation.